**Searching a codebase in Claude Code without changing it**

Finding files, searching code, and working out how a project fits together all produce output that would crowd the main Claude Code conversation. When Claude needs that understanding and has no changes to make, it delegates to a fast built-in agent that has Bash and MCP tools but lacks Edit, Write, and NotebookEdit. The results stay in that agent's context and out of the main one. This built-in subagent is named Explore.